Customers of a 3D-printing shop chat with Claude while a slow slicing job estimates their print. In testing, Claude says the estimate is underway, the program exits, and the number never reaches the conversation.

The shop is using async tools on the Claude API, where a slow tool call is answered right away with `status: "running"` and the real result follows later. Two rules apply. First, the SDK tool runner (beta) doesn't support async tools, so the developer must write a manual loop. Second, that loop can't treat a `stop_reason` of `end_turn` as the finish while a call is still running, because it has to stay alive to send that call's result.

The exit condition therefore has two parts: Claude has ended its turn, and no call remains in progress. Here the loop waits for the slicing job and delivers the estimate to Claude.